A family law clinic student has a clean, accurate letter and a supervisor who is in court until tomorrow. The letter looks finished, and she asks herself whether she can just send it.

The client-letter skill in the legal-clinic plugin of Anthropic's claude-for-legal repository says no. It states: "This is a student draft for supervising-attorney review, not a final letter." The reason it gives is that sending the letter has legal consequences for the client and may constitute legal advice or communication on the client's behalf.

The required order is specific. A licensed supervising attorney reviews, edits and signs off before the letter leaves the clinic, and the skill's instruction is "Do not send without supervisor approval." She holds the draft until her supervisor has approved it.